The `fallbacks` field is worth keeping on later turns of a conversation that uses server-side fallback, the beta Claude API feature that retries a refused request on another model. With the field still in the request, sticky routing skips the first model. That controls spend, because the developer doesn't pay for an attempt that is likely to be declined.